Study Participation Data, Anthropic's term for the responses, associated account data and metadata collected in an Anthropic Interviewer session, may be shared with select third parties such as external researchers or journalists. Anthropic's stated reasons are to support open research and to inform public understanding. The sharing is consistent with the choices that the participant makes during a session, where applicable. These terms cover sessions completed on or after March 23, 2026.